**Q: I'm new to sales ops. What does the Claude Cowork sales plugin used at Anthropic do, and does it save time?**

It encodes how the team's best sellers work as five skills, according to Anthropic's guide "How teams at Anthropic use Claude Cowork":

- A morning briefing organizes the day.
- Call prep pulls the full account context into one brief.
- Post-call follow-up drafts the email and updates the opportunity.
- Competitive intelligence tracks what is moving in the market.
- Asset creation generates custom collateral on demand.

Anthropic says the morning briefing organizes the day in about two minutes. Call prep that took thirty minutes of manual research now happens in the background while the rep is on the previous call.